# With or Without a Calendar Connector: Two Paths in Common Room's weekly-brief

The partner-built Common Room plugin, published in Anthropic's knowledge-work-plugins GitHub repository, has a command stored as `commands/weekly-brief.md`. Its job is to generate a weekly prep briefing out of Common Room data and the user's calendar, and it tells Claude to do so by following the plugin's weekly-prep-brief skill. How the list of meetings is obtained depends on whether a calendar connector, written `~~calendar` in the command, is available.

| Question | `~~calendar` is available | `~~calendar` is not available |
|---|---|---|
| Where do the meetings come from? | Claude retrieves them through the connector | Claude asks the user to list them |
| Which meetings are wanted? | All external customer-facing meetings in the date range | The user's external calls |
| What else is specified? | Filter out internal meetings and focus on calls with customers, prospects or partners | Give the company name, date and attendees |

**If the connector is in place,** the command's first step applies. Claude is directed to pull the external meetings and leave the internal ones out of the briefing.

**If the connector is absent,** the second step takes over. It reads: "If no ~~calendar connector is available, ask the user to list their external calls (company name, date, attendees)." A user in this position can prepare by having those three details ready for every call.

Both paths are steps that the command lists under its instruction to follow the weekly-prep-brief skill, and both lead to a weekly prep briefing.